**Q: Our Zoom Video SDK users report three camera complaints: some see only black, some can't get video going, and some say it looks bad. Are these one problem?**

The Video SDK troubleshooting reference in the Zoom plugin, a partner-built Claude plugin in anthropics/knowledge-work-plugins, treats them as three issues, each with its own possible cause and solution.

- **Black screen:** permission may have been denied. Request camera permission.
- **Video not starting:** the camera may be in use. Close other apps that are using the camera.
- **Poor quality:** bandwidth may be limited. Check the network connection.

All three appear in the reference's "No Video" table, and the reference is written to cover the Video SDK across all platforms.